**Q: That `<ORGANIZATION_UUID>` in the key tag is my Azure tenant ID, right?**

No, it comes from Anthropic. In the `anthropic-org-<ORGANIZATION_UUID>=true` tag on an Azure Key Vault key used as a Claude customer-managed encryption key (CMEK), the placeholder stands for your Anthropic organization ID. Write the UUID in lowercase and drop the `org_` prefix.

There are two places to copy it from:

- Claude Console: platform.claude.com/settings/organization
- claude.ai: **Organization settings > Organization and access**

The tag isn't only for new keys. You can use a key that already sits in your vault, provided it's a supported type, but you must add the organization tag to it first. Verification fails without the tag.